# Troubleshooting web search and web fetch in Managed Agents

These entries cover the `web_search` and `web_fetch` tools in Claude Managed Agents (beta). `allowed_hosts` is the host list of an environment with `limited` networking, and `allowed_domains` is a web tool's own list.

**Creating or updating a session returns a 400 error.** In a `limited` environment, check whether an enabled web tool has an `allowed_domains` entry outside `allowed_hosts`. Creation fails in that case, as does an update that adds such an entry. Remove the entry or add the host, keeping in mind that an added host is also open to sandbox code.

**A deployment's session starts but misses a site.** Sessions started by a deployment, on schedule or by manual run, are created despite that mismatch. The tool then returns nothing from hosts outside `allowed_hosts`.

**Neither tool returns any page or result.** An `allowed_hosts` list with no entries has this effect. A tool without a list of its own is likewise held to `allowed_hosts`. Neither explanation applies to an `unrestricted` environment or a self-hosted sandbox, which do not limit the web tools.

**Nothing comes back from `example.com`, although creation succeeded.** The tool may list `example.com` while `allowed_hosts` has only `*.example.com`. The creation check treats the first as within the second, yet the tool gets nothing from the bare domain. Add `example.com` to `allowed_hosts`.

**The tool's calls return error results while the session continues.** An administrator may have turned the tool off on the **Capabilities** page of the Claude Console, whose settings also apply in sessions.

**A domain on the tool's list is still unavailable.** The same page can restrict domains. Each search result or fetched URL must then pass the organization's restrictions as well as the tool's lists.